A compaction request, as used by on-demand compaction on the Claude API, begins as a copy of a request that already went out. It keeps exactly the same `messages`, runs on the conversation's model, and uses the conversation's `system`, `tools` and `thinking` settings. One field is added:

```json
"compaction": {"type": "summarize"}
```

`max_tokens` must leave room for a summary. The beta header value `compact-2026-09-04` belongs on this request and on each request that carries the resulting `compaction` block.